**`anthropic.sessions.events.*` spans in a Managed Agents trace**

`anthropic.sessions.events.stream` and `anthropic.sessions.events.list` are the OpenTelemetry spans that appear when the Anthropic SDK's session tool runner streams and lists the events of a Claude Managed Agents session. `anthropic.sessions.events.send` records a call to `sessions.events.send`, which delivers either a user message or a tool result. With both SDK tracing and API tracing set up, each of these requests produces a pair: a CLIENT span from the SDK, and under it as a child, a SERVER span of the same name from the API.